**Q: My agent edits hundreds of files through the Claude API, and I clear old tool results so the run fits in the context window. But then Claude forgets what it already changed. Is there a pattern for this?**

Yes: pair context editing with the memory tool. Context editing (beta) is the Claude API feature that removes selected content, such as old tool results, from a growing conversation. The memory tool gives Claude files it can write notes into and read back later.

The combination suits a long workflow that would outgrow the context window while details from earlier tool results still matter. Claude records those details in memory files, and once the original results are cleared it looks them up there. In your case, Claude can maintain a summary of the edits it has finished as it moves through the files.